On Monday morning, an IT administrator finds that the job fetching his company's list of Claude batch runs failed with status 400. The monitoring log recorded only the status number, and the error handler treats every 400 the same way.

For the Claude API's List Message Batches endpoint (`GET /v1/messages/batches`), the status alone does not tell him which problem occurred. The response body carries a specific code in `error.details.error_code`. This endpoint names two such codes, and both arrive with HTTP status 400: `claude_code_key_creator_not_member` and `organization_on_hold`. He updates the handler to log `error.details.error_code` and to branch on those two values. He also keeps a fallback path, because this method, like any method in the Claude API, can return the general HTTP errors as well.